**board-minutes (Corporate Legal plugin)**

board-minutes is the component of the Corporate Legal plugin, listed in the Claude marketplace, that drafts minutes of board or committee meetings. The listing says that the drafts follow the user's house format. It also says that board-minutes auto-detects upcoming board and committee meetings from the user's calendar and asks for the agenda and any slides or pre-read materials.